A regulatory affairs associate at a small biotech keeps getting questions from her chief medical officer about what American and European regulators expect. Every answer she gives draws the same follow-up: which document, and which page? She already works in Claude and wants a research source she can attach there.

Rhizome AI, a plugin listed in the Claude Marketplace on claude.com, is aimed at that need. Its listing says it will "Answer any FDA, EMA, or other HA question with exact, page-level citations and exhaustive research," where HA stands for health authority. A page-level citation would let her point her boss to the precise spot in a regulator's document. To use it, she opens the listing at claude.com/marketplace/plugins/rhizome-ai and selects "Add to Claude." The promise of exact citations and exhaustive research is the plugin listing's own claim.